# The Structure of the Model Context Protocol (Specification 2026-07-28)

The Model Context Protocol (MCP) is built from seven components. In specification version 2026-07-28 they are:

1. **Base Protocol**, the core JSON-RPC message types.
2. **Versioning and Compatibility**, covering protocol version negotiation, extension negotiation and interoperability with earlier revisions.
3. **Message Patterns**, namely request and response, multi round-trip requests (MRTR), and subscribe and notify.
4. **Authorization**, an authentication and authorization framework for HTTP-based transports.
5. **Server Features**, the resources, prompts and tools that servers expose.
6. **Client Features**, where clients provide elicitation.
7. **Utilities**, cross-cutting concerns such as argument completion and pagination.

The first three form the mandatory core: every implementation MUST support the base protocol, versioning and the message patterns. The remaining four MAY be implemented as the application requires. This modular design keeps concerns separate and lets an implementation support exactly the features it needs.

Three features carry a deprecation notice in this version. Sampling and root directory lists are deprecated among the client features, and logging is deprecated among the utilities. Elicitation, argument completion and pagination are not marked this way.

At the base layer, all traffic between clients and servers MUST follow JSON-RPC 2.0. An operation begins when the client sends the server a request, written here in TypeScript notation:

```typescript
{
  jsonrpc: "2.0";
  id: string | number;
  method: string;
  params?: {
    [key: string]: unknown;
  };
}
```

The `method` is a string, and `params` is an optional object with string keys.